Two Kubernetes deployments of an MCP tunnel on Claude Platform (research preview) can keep their setup output under different secret names. One installed with the Helm chart uses a secret named after the release, because the chart passes `k8s-secret:<release>`. One that runs the `setup` binary in a pod with no destination given gets the auto-detected default, `k8s-secret:mcp-tunnel`. Both names are values of the `--output` flag, which is mandatory when the binary runs outside a pod.